The `required_providers` block of a Terraform module has to name the Anthropic provider whenever that module uses one of the provider's resources or data sources. The entry needs this line:

```hcl
source = "anthropics/anthropic"
```

Each such module carries the line in its own block. When it's missing, Terraform goes looking for `hashicorp/anthropic` instead, and the result is a failed `terraform init`.